`allowedWorkspaceFolders` affects which instruction files load in Claude Desktop's Cowork and Chat. In v18.19841.1 (2026-12-01), third-party (3P) deployments changed so that `~/.claude/CLAUDE.md` and `~/.claude/rules` don't load when this setting lists the home folder or a folder above it. Instructions meant for all Cowork tasks go in Global instructions in Settings instead.